"Our vendor's logo isn't on Anthropic's partner list, so do we have to switch?" A developer at a bike-share operator asks this after building a station-rebalancing agent on Claude Managed Agents.

The logo is the wrong test. Claude's OpenTelemetry tracing covers Messages API requests, tool uses and Managed Agents sessions, and a tool can receive those traces if it accepts the OpenTelemetry Protocol (OTLP). Being an Anthropic partner is not required. The developer should ask the vendor one question: does the product accept OTLP?

If it does, a user with the Admin permission adds it as a destination in the Claude Console or with the Admin API. That is API tracing, which records Managed Agents turns; SDK tracing alone does not. It is offered on the Claude API, Claude Platform on AWS and Claude Models on Google Cloud (Anthropic managed).